Stream failures in the Claude API come in two forms besides the error event, which is an error that the API sends inside the stream. A request that fails before the stream starts yields the SDK's ordinary errors, caught by error code, HTTP status or connection failure. A connection that drops in mid-stream delivers no error event, and the regular connection branch, `anthropic.APIConnectionError` in the latest Python SDK, might not catch it.